**What is the cold-start interview in Anthropic's regulatory plugin for, and why does it ask what I consider "material"?**

The `cold-start-interview` skill sets up the `regulatory-legal` plugin (the Regulatory Counsel Plugin) in the GitHub repository anthropics/claude-for-legal. It does three things: it builds your watchlist of regulators, indexes your policy library, and learns your materiality threshold, meaning what counts as important enough for you to hear about.

The skill states its reasoning plainly: "Every regulator publishes constantly. Most of it doesn't matter to you." Once the plugin knows which regulators to follow and what "material" means in your setting, its monitoring can surface signal instead of noise.